The Skills API (the `/v1/skills` endpoints for creating and uploading custom Agent Skills) is one of two upload routes that Skill content scanning does not cover. The Claude Console is the other. Scanning is a feature that Claude Enterprise organizations can turn on, and it applies to custom Skills uploaded in claude.ai and Claude Cowork. An organization that has enabled it therefore cannot count on it for any Skill added through the API or the Console.